An in-house developer at a utility company maintains a mobile app for field technicians, built with SAP Mobile Development Kit (MDK). This month he has to change some rules in the existing app, check that its actions are valid, and set up a second project from nothing. He wonders whether one tool could give him AI help with both the old app and the new one.

The SAP MDK Server plugin in the Claude marketplace fits, because its listing says that it lets developers both build and modify MDK applications with AI assistance. The plugin is a Model Context Protocol (MCP) server, and the listing names four kinds of work: schema lookups, action validation, rule editing and project scaffolding. His rule changes fall under rule editing, his checks fall under action validation, and the new project's setup falls under project scaffolding. Schema lookups are the fourth kind of help on offer.